A platform administrator maintains a spreadsheet of Claude models for his company's developers. It records where each model is in its life and whether it can search the web or run code. Updating it by hand takes time, and he would like a small .NET script to produce it.

The `/v1/models` endpoint is the place to read from, with version 12.54.0 (2026-10-07) of the Anthropic C# SDK. That release made three additions that match his columns. It added lifecycle stage fields and a lifecycle stage filter to `/v1/models`. It added a `line` field on model objects. It also added web search and code execution support to model capabilities. With 12.54.0, his script can filter models by lifecycle stage and read those capabilities for each one.